# How to act on a `user_profile.program_status_updated` webhook event

This procedure is for a platform that offers Enterprise Frontier Safeguards (EFS) to its customers on Claude Platform and has subscribed a webhook endpoint to EFS status change events.

**1. Check the event type.** The top-level `type` is `"event"`. The specific type is in `data.type`:

```json
{
  "type": "event",
  "id": "whe_8c1d3e7a2f9b4d6e0a5c7f1b3d9e2a4c",
  "created_at": "2026-11-20T17:02:41Z",
  "data": {
    "type": "user_profile.program_status_updated",
    "user_profile_id": "uprof_011CZkZCu8hGbp5mYRQgUmz9",
    "id": "uprof_011CZkZCu8hGbp5mYRQgUmz9",
    "organization_id": "org_011CZkZBj9RsYd3wNcHvKq6t"
  }
}
```

**2. Take the profile ID.** The payload has no status in it. The value to extract is `data.user_profile_id`, which names the customer's user profile.

**3. Retrieve that profile.**

```
GET /v1/user_profiles/uprof_011CZkZCu8hGbp5mYRQgUmz9
```

Read `programs.efs` from the response, or `Programs.Efs` in the C# and Go SDKs.

**4. Read both levels.** Look at `programs.efs.status`, then at the `status` of each entry in `programs.efs.features`. A single feature can drop to `inactive` while the overall status remains `active`, so a handler that compares only the overall value misses that change.

**5. Tolerate repeats and empty changes.** One change might produce several events, each with a different top-level `id`. Removing duplicates by `id` therefore doesn't collapse them into one. An event might also arrive when `programs.efs` shows no visible difference. A handler that stores whatever the retrieved profile currently reports gives a correct result in both cases, however many times it runs.